Consider a turn in which the model both searches the web on Anthropic's infrastructure and calls your on-device `FindRestaurantsTool`. The search result may show up in a later response than the one containing the search call. The per-segment lookup `entry.claudeServerToolActivity(for: segment)` then reports the call with no `outcome`. In the beta Swift package Claude for Foundation Models, which runs on Apple's OS 27 betas, matching that call to its result is possible only through `session.transcript.claudeServerToolActivities`.